The spring workshop went well, and now Farid's company has an autumn summit to schedule. Farid, who maintains the MCP server, looks for the summit in Claude Code's `@` menu and finds only the spring agenda.

That is expected. The existing MCP resource, a function named `spring_workshop_agenda` at the address `agenda://spring-workshop`, returns the spring workshop's agenda and nothing else. To offer another event's agenda, he adds a second function with its own address. In version 2 of the MCP Python SDK, it could look like this:

```python
@mcp.resource("agenda://autumn-summit", mime_type="text/markdown")
async def autumn_summit_agenda() -> str:
    """Start and end time of each talk at the autumn summit."""
    response = await api.get("/events/autumn-summit/agenda")
    response.raise_for_status()
    return response.text
```

Because this function doesn't check who is asking, he should add it only if everyone who can connect may see that agenda.